**Getting a support agent into a customer's live session**

Priya builds the help desk tools for an online furniture shop. A customer already has a shared browsing session running, and she needs to work out how one of her support staff gets into that particular session.

The cobrowse-sdk skill of the partner-built Zoom plugin, in Anthropic's knowledge-work-plugins repository, calls this step agent integration. In the Zoom Cobrowse SDK, as that skill describes it, the agent joins an active customer session by PIN, using an agent-role token.

Priya's agent side therefore needs three things in place: a customer session that is currently active, the PIN used to join it, and a token that carries the agent role. For more detail, the skill's Agent Integration page points to its Get Started guide and to the official Authorization reference.